Mei, a real estate agent, does nearly everything from her iPhone, and she pays for Claude through the App Store there. Her colleague Rafael pays the same way on his Android phone. Both hear about a Claude discount at an office meeting and ask how to apply it to their phone-billed subscriptions.

Neither can. Claude subscribers who pay through an App Store, whether iOS or Android, are unable to take advantage of promotions at this time. If Mei or Rafael would rather have a direct Claude subscription, they need to cancel the App Store subscription and resubscribe once the current term ends. They should not expect the switch to unlock the discount, though: Claude coupons and promotions are generally only available to users trying a paid plan for the first time, and both of them have already been paid subscribers.